A junior developer at a recruiting firm has been asked to make the company's in-meeting interview tool respond when things happen in a call. He has never wired one up and needs the basic sequence.

The Zoom Apps SDK handles this through event subscriptions, as documented in the zoom-apps-sdk skill of the partner-built Zoom plugin. There are three steps. The app imports `zoomSdk` from `@zoom/appssdk`, awaits `zoomSdk.config()` with a `capabilities` array and `version: '0.16'`, and then calls `zoomSdk.addEventListener` with an event name and a handler function. The order matters, because listeners must be registered after configuration succeeds, and every event used must appear in `capabilities`.

```javascript
import zoomSdk from '@zoom/appssdk';

await zoomSdk.config({
  capabilities: ['onMeeting', 'onParticipantChange', 'onAuthorized', ...],
  version: '0.16'
});

zoomSdk.addEventListener('onMeeting', (event) => {
  console.log('Meeting event:', event);
});
```

The `...` stands for any further capabilities that his app needs.